A cluster administrator starts machines for Claude Code sessions only when work arrives. Her health check gives each new machine thirty seconds to respond, and lately it kills some of them before they ever pick up a session.

The check is too impatient for the current behavior. Claude Code 2.1.345 (December 10, 2026) changed on-demand self-hosted runners so that they keep trying to register, and `/healthz` doesn't answer meanwhile. A liveness probe, the automated check that decides whether a process is still alive, can mistake that silence for a failure. The release said to give a liveness probe two minutes or more. The administrator should raise her probe's allowance on `/healthz` from thirty seconds to at least two minutes for on-demand runners.